Two co-maintainers, Henrik and Sol, agreed to offer their Claude Code plugin under both MIT and Apache terms. Henrik now has to state that in the plugin's configuration and is unsure how to spell it.

The `license` field in `plugin.json`, the plugin's manifest, is a string that holds a software license identifier. The plugin-dev manifest reference specifies the format as an SPDX identifier, a short code from the full list at https://spdx.org/licenses/. A single license looks like `"MIT"`. Multiple licenses are written as one string, in parentheses, joined by `OR`:

```json
{
  "license": "(MIT OR Apache-2.0)"
}
```

The value remains a single string even though it names two licenses. Henrik checks both identifiers against the SPDX list and uses this exact form.